When the decision about whether to think, and for how long, should rest with Claude, a Claude Messages API request uses adaptive thinking: `thinking.type` set to `"adaptive"`, optionally joined by `display` and the beta field `block_binding` (beta `thinking-binding-controls-2026-08-01`). A request that wants no thinking, on a model that permits this, sets the type to `"disabled"` and puts nothing else in the object:

```json
{"thinking": {"type": "disabled"}}
```